When an application's own server carries every tool definition for Claude and also runs every tool, the developer bears the whole load. That load can be handed to separate servers that specialize in particular services and take care of both the definitions and the execution. Shifting the burden this way is the purpose of the Model Context Protocol (MCP), and the specialized servers are called MCP servers.